**My Managed Agents session feels slow, and I suspect either a flaky tool or one bloated thread. Do I need to compute those stats from the events myself?**

The Console already shows them. Open the Claude Managed Agents session viewer (available to Developers and Admins) and press `d` to bring up the Inspector side panel.

For the tool theory, go to the **Tools** tab. Every configured tool appears there with its call count, failures and median duration, and you can jump to any individual call. For the thread theory, use the **Threads** tab, which reports status, context size and cost for each thread. It also charts context size for the current thread, and you can switch threads from there to look at another.